**`allowManagedHooksOnly` (Claude Code managed setting)**

`allowManagedHooksOnly` restricts which hooks Claude Code runs. Set to `true`, it lets only managed and admin-approved hooks run. The key goes in managed settings, the enterprise-wide tier with the highest priority in Claude Code's configuration, so user and project settings cannot override it. On Claude Enterprise, an Owner or Primary Owner defines it in the admin console without needing device management, or IT deploys it directly to devices.

```json
{
  "allowManagedHooksOnly": true
}
```